What has to be in place before a dental practice software team can accept Anthropic's healthcare terms on its own, without a back-and-forth? The team's lead developer wants a pre-flight list.

The configuration is called HIPAA readiness, and Claude Models on Google Cloud (Anthropic managed) lets an organization enable it in the Claude Console when three conditions hold. The organization has active negotiated pricing with Anthropic. It has no zero data retention (ZDR) arrangement. And the person enabling it opens the Claude Console with the `roles/claude.admin` IAM role.

If a condition isn't met, the route is the Anthropic account representative or the Anthropic sales team. The lead should treat the decision as final: after HIPAA readiness is enabled for the organization, the configuration is permanent, and no administrator can disable it.